**Does `evaluated_permission` flip to `allow` once I approve a Managed Agents tool call?**

*I want to use it as my "already approved" flag so users aren't prompted twice after a dropped connection.*

It won't work as that flag. In Claude Managed Agents (beta), a tool call you already approved still shows `ask` in `evaluated_permission`. After a reconnect, check the session's events for your earlier `user.tool_confirmation` before sending another. The confirmation refers to the call through `tool_use_id`, which holds the call's event ID.

The Python SDK returns the history with `events.list`:

```python
history = client.beta.sessions.events.list(session.id)
confirmations = [
    past_event
    for past_event in history
    if past_event.type == "user.tool_confirmation"
]
```

If one of those is your confirmation for the call, don't prompt the user or confirm again.